**Where to take a problem as a Claude for Government user**

Sort the problem by its subject before asking for help. When the trouble lies with the Claude Desktop application, for example something in it is not working, contact your IT help desk. When the question concerns what you are permitted to use in Claude for Government or how much usage you are allotted, the right person is your organization's owner.